Shipping quotes at a print-on-demand shop depend on a parcel object nested inside the arguments and on an optional pickup date in a strict format. The developer has been cramming sample calls into the function's explanatory text. The Claude Messages API has a dedicated place for them: `input_examples`, a field that can be added to a tool definition. It is worth considering for complex tools, meaning those with nested objects, optional parameters or format-sensitive inputs. The field takes an array of example input objects, and every one must be valid against the tool's `input_schema`, the JSON Schema for its parameters. An example that leaves out the required `parcel` object would break that rule.

```json
{
  "name": "quote_shipping",
  "description": "Quotes the shipping price for one parcel. Use it when a buyer asks what delivery costs.",
  "input_schema": {
    "type": "object",
    "properties": {
      "parcel": {
        "type": "object",
        "properties": { "weight_grams": { "type": "integer" } },
        "required": ["weight_grams"]
      },
      "pickup_date": { "type": "string", "description": "YYYY-MM-DD" }
    },
    "required": ["parcel"]
  },
  "input_examples": [
    { "parcel": { "weight_grams": 450 }, "pickup_date": "2030-03-14" },
    { "parcel": { "weight_grams": 1200 } }
  ]
}
```